`model_lifecycle` is an optional List of String argument of the Anthropic Terraform provider's `anthropic_models` data source. It accepts up to 3 values and keeps models that are in any of the given lifecycle stages: `active`, `deprecated` or `retired`. With the argument omitted, the list holds the `active` and `deprecated` models. Models that are `retired` show up only if `retired` is requested explicitly. An empty list matches nothing.

```hcl
data "anthropic_models" "all_stages" {
  model_lifecycle = ["active", "deprecated", "retired"]
}
```